Pointing a sync command at the whole project folder looked like the quickest option to a developer who had forked an open-source pharmacy-shift scheduler and added two Claude Managed Agents files. The fork also holds dozens of files she has never opened.

`ant apply`, the Anthropic CLI command (`ant` 2.18.0 or later) that creates or updates Managed Agents resources from files, walks `.` or any directory to any depth. It applies everything that looks like a resource. Claude Code plugins, conda (`environment.yml`) and Kubernetes (`deployments/`) use the same names, so unrelated files in a cloned repo can be picked up. She should list her two files by name and preview the plan first:

```sh
ant apply --dry-run -v agents/scheduler.md environments/cloud.yaml
ant apply agents/scheduler.md environments/cloud.yaml
```

Passing `.` or a directory makes sense only when the whole tree is meant to be applied.